**Two uses of Claude at Shopify, compared**

Shopify powers commerce for millions of businesses around the world, from first-time entrepreneurs to enterprise brands, which sell through online stores, brick-and-mortar locations and everything in between. Anthropic's customer case study on the company reports two separate uses of Claude, one facing merchants and one facing staff.

| | Sidekick | Claude Code |
|---|---|---|
| Users | Merchants of all sizes | Shopify employees, engineers and non-engineers alike |
| Role | AI-enabled commerce assistant built by Shopify with Claude on Google Cloud | Means of building and deploying internal tools |
| What it connects to | Shopify knowledge, context and data | Shopify's platform for standing up tools |
| What users get | Personalized, expert-level commercial guidance through conversational AI with advanced reasoning | Applications created in minutes rather than days |

The internal use reached beyond specialists. Employees who weren't front-end developers could build professional interfaces and workflows that had previously required specialized expertise, according to the case study.

Andrew McNamara, Vice-President & Head of Machine Learning at Shopify, explained the adoption. "Claude Code has transformed how we build internal tools at Shopify," he said, adding: "It's pretty heavily used across the company because it integrates directly with our platform for standing up tools." He also observed that everyone was more efficient from using these models, in content creation, email writing and other uses as well as in coding.